A tooling engineer's script has just placed a grid of figures on a slide, and he needs to confirm in code that the grid is a true table and not lines of text that merely look like one. The pitch-deck skill's PowerPoint XML Reference, in the anthropics/financial-services repository, makes this check mandatory: after creating any table, you must verify that it is an actual table object rather than text with separators.

Its programmatic check uses python-pptx, the Python library for PowerPoint files:

```python
for shape in slide.shapes:
    if shape.has_table:
        print(f"✓ Found table: {len(shape.table.rows)} rows, {len(shape.table.columns)} columns")
```

The loop visits each shape in `slide.shapes` and tests `shape.has_table`. For each real table, it prints the row count from `len(shape.table.rows)` and the column count from `len(shape.table.columns)`. If nothing prints, the loop found no table object on that slide.